**Q: I'm the admin who would have to turn these features on for our company. Does Anthropic's webinar on Research and the Google Workspace integration have anything for me, or is it aimed only at end users?**

It has material for administrators. Anthropic's on-demand webinar "Claude for Work: Unlocking the power of Claude with research and the Google Workspace integration" includes implementation guidance for administrators who enable these features across their organization. The features in question are Claude's Research capability, which conducts multiple searches across connected internal data and the web, and the Google Workspace integration. Anthropic's page for the session also says that attendees will get guidance on using the tools within their organization.